**Q: I'm reading the chatbot setup example in the Zoom plugin. How does its webhook handler decide what to do with an incoming request?**

The Team Chat chatbot example in the Zoom plugin (`partner-built/zoom-plugin` in the anthropics/knowledge-work-plugins repository) keeps this logic in `handleWebhook`, inside `routes/webhook.js`. It works in three steps. It first checks the request's signature with `verifyZoomWebhookSignature(req)`. It then pulls the event name and payload out of the request body. Finally, a `switch` on the event name sends the request to the matching case.

```javascript
verifyZoomWebhookSignature(req);

const { event, payload } = req.body;

switch (event) {
  case 'endpoint.url_validation':
    return handleUrlValidation(req, res);
  // further cases follow
}
```

Because the signature check comes first and throws on failure, a request with a bad signature never reaches the `switch`.